# Ground Rules for a Coding Agent That Runs `ant apply`

Suppose a coding agent is asked to set up a Claude Managed Agent, the hosted agent whose loop Anthropic runs. It works in a shell with no terminal, on someone else's account. These rules keep the user in control.

**1. Check the CLI first.** `ant --version` must report 2.18.0 or later. If `ant` is older or missing, offer to install or upgrade it, and ask before running an installer. Sign-in depends on the platform. On Claude Platform on AWS, the user sets `AWS_REGION` and `ANTHROPIC_AWS_WORKSPACE_ID` instead of running `ant auth login`. Claude Models on Google Cloud (Anthropic managed) needs the latest `ant` and has its own setup in place of that login.

**2. Write the definitions.** The agent goes in `agents/<name>.md`: YAML frontmatter with `name`, `model`, `tools`, `mcp_servers` and `skills`, then the system prompt as the Markdown body. The sandbox goes in `environments/<name>.yaml`, unless an existing environment is being reused. In that case skip the file, which would create a second environment, and use the existing `env_...` ID.

**3. Preview, naming each file.**

```sh
ant apply --dry-run -v agents/triage.md environments/triage.yaml
```

This prints the whole plan, field by field, and alters nothing. Passing `.` or a folder is unsafe: the directory is walked, and lookalikes such as a Claude Code plugin's `agents/*.md` and `skills/*/SKILL.md` get created too.

**4. Wait for approval.** With a terminal, `ant apply agents/triage.md environments/triage.yaml` asks and then creates. Without one, it prints the plan and exits unless `--yes` is present. That flag represents the user's consent, so show the dry-run plan and add it only after they agree.

**5. Stop on surprises.** If the plan touches anything the coding agent did not write, ask. Never add `--force` or `--prune` unprompted. After later edits, the same apply command updates the resources.